**Why a subagent's report is checked before Claude sees it**

Web pages, files, and command output can hold instructions directed at your main conversation, and a Claude Code subagent may read such material without you ever looking at it. To address this, every final report from a subagent is inspected ahead of Claude reading it. No words get deleted or rephrased. The visible effects are limited to added backslashes within the text and a marker line placed at the top. Claude Code calls this step subagent output scanning.